**What trusting an organization changes, and what it leaves alone**

Claude Managed Agents (beta) restricts Claude API calls made by code in `limited` cloud sandboxes. The usual response is to move the calls out. For a call that can't be moved, the session's organization (the one running the session) can add the credential's owner to a list of trusted organizations.

| Topic | After trust is added |
| --- | --- |
| The trusted organization's API keys and access tokens | Work in your sandboxes as the session organization's do |
| Calls that fail with a key from any organization | Must still be moved |
| Calls that trigger a Claude Code routine in another organization | Must still be moved, even when that organization is trusted |
| Data retention, encryption and region | Follow the trusted organization's settings for calls using its credentials |
| The agent's tool settings, approvals and budget | Don't apply to those calls |
| Sandboxes already running | Unchanged; start a new session |

Trust also opens a path for data to leave. Malicious code in a sandbox can send your data to a trusted organization, so the bar is whether you would trust it with everything in your sandboxes.

Setup is one-sided. A user with the admin role in the session's organization enters the ID under **Trusted organizations for sandboxes** on the Security page of the Claude Console, and the other organization does nothing. The list holds up to 20 organizations.

Some organizations don't have this option and must move their calls. That applies when the session's organization has HIPAA readiness turned on, is on Claude Platform on AWS, is on Claude Models on Google Cloud (Anthropic managed), or belongs to a K-12 school or district.